An observatory's telescope-scheduling assistant is moving from Amazon Bedrock to Amazon Bedrock (bedrock-runtime). It runs on Claude Mythos 5 and depends on all-night sessions being summarized as they grow.

The move calls for a model check. Threshold compaction, which summarizes older context once input tokens reach a trigger, is listed with Claude Mythos 5 on Amazon Bedrock but not on bedrock-runtime. For the Messages API, in beta, bedrock-runtime supports Claude Opus 5.6, 5.5, 5, 4.8, 4.7 and 4.6; Claude Sonnet 5.6, 5.5, 5 and 4.6; Claude Haiku 5.5; Claude Fable 5.2, 5.1 and 5; and Claude Mythos 5.2 and 5.1.

To stay in the Mythos family after the move, the developer picks Mythos 5.2 or 5.1. Requests opt in with a `compact_20260112` edit in `context_management.edits` and the `compact-2026-01-12` beta header.